**Q: Our firewall lets Cowork reach Ubuntu's package servers, with rules we wrote before December. Do those rules need to change, and which hosts are involved?**

Check that they allow HTTPS. In Claude Desktop v19.9903.0 (2026-12-10), which bundled Claude Code 2.1.341, Cowork began getting Ubuntu package updates over HTTPS. Where Cowork reaches Ubuntu's servers through a firewall, HTTPS has to be allowed to these hosts:

- `archive.ubuntu.com`
- `security.ubuntu.com`
- `ports.ubuntu.com`, on Arm computers

The first two apply wherever you let Cowork reach Ubuntu's servers, and the third is an addition for Arm machines. If your fleet includes any Arm computers, make sure that their traffic is allowed to all three over HTTPS.